The `ANTHROPIC_API_KEY` environment variable does not belong on the worker host of a Claude Managed Agents self-hosted environment (`config.type: "self_hosted"`). The worker host is where the agent's bash commands, file operations and code execute, so setting the variable there exposes an organization-scoped credential to the agent's tool calls. Some operations do require the API key, including the control-plane `stats` and `stop` calls on the environment's work queue, which use the `managed-agents-2026-04-01` beta header. Make those calls from outside the worker host.